Reading a million tokens from the prompt cache for $1 means paying a tenth of a $10 base input rate. Writing to the cache costs more than ordinary input on the same model: $20 per million tokens for the 1-hour cache and $12.50 per million for the 5-minute cache. This set of caching rates applies to Claude Mythos 5, and the 10% read ratio does not hold for every Claude model.